**Does a lowered effort level reset after one reply?**

It doesn't. After a `system` message drops a Claude conversation to `low`, the following turns remain at `low` until another message sets something else. Getting back to `high` therefore takes a later message that changes the level. The change also has to wait for its starting point, which is a `user` turn containing new input, and returning only `tool_result` blocks doesn't qualify. Both timing rules belong to per-message effort, a Claude API beta on select models.